**Turning off a Claude share link**

*I posted a link to one of my Claude chats in a group thread and now I regret it a little. Can I kill that link from inside the chat?*

Yes, this is called unsharing. In the chat, go to the "Share" menu, click the visibility dropdown, and change the setting from "Public" to "Private". Making that switch disables the direct link you handed out. Should you decide to share the same chat again later, be aware that the snapshot, meaning the shared copy of the conversation, gets updated to include any messages sent since the earlier share.